**Exit criteria for the Expansion phase of a Claude rollout**

*We're past the pilot and have several departments on Claude. How do I know this middle stage is done?*

Expansion, the second of the three rollout phases, ends when three conditions are met. Every onboarded department has a maintained plugin (a package of skills and connectors) with a named owner. A skills workshop has run in each department, and a majority of attendees either built or adopted a skill, so attendance alone doesn't count. And requests about connectors and governance are flowing through a defined process. With those in place, you move to Phase 3, Scale and Monitor.